**I'm not a maintainer, only an occasional contributor. Am I even allowed to suggest retiring part of the MCP spec?**

Yes. Any contributor may propose deprecating a Model Context Protocol (MCP) specification feature. The same right covers proposing an extension of a deprecation timeline, or restoring a Deprecated feature to Active. The vehicle in each case is a Specification Enhancement Proposal (SEP), and the SEP needs a sponsor. A deprecation SEP must identify the feature, state the rationale, document the migration path or say that none is required, and specify a minimum deprecation window. Proposing does not settle the matter, since approval belongs to the Core Maintainers, subject to Lead Maintainer veto.